**How does the `status` field line up with plain results and `is_error`?**

I learned tool use on the Claude Messages API when a `tool_result` either had `is_error: true` or didn't. With async tools there's `status` as well. Should I set both to be thorough?

**Answer:** Set one or the other. A block can't have both `status` and `is_error`, and `is_error: false` counts. Two equivalences connect them. A block with neither field means the same as `status: "completed"`: the call has ended. `status: "failed"` means the same as `is_error: true`: the call has ended with an error, and its `content` must be text and can't be empty. A first result without `status` is therefore final and accepts no late results. Batch processing doesn't allow the `status` field, so use `is_error: true` for errors there.